**When I list federation issuers, do I get a bare JSON array back? I'm writing the parser now.**

The response is an object, so don't parse it as a top-level array. The Claude API's List Federation Issuers endpoint, `GET /v1/organizations/federation_issuers`, returns two fields. `data` is an array of `FederationIssuer` objects, one for each issuer on the current page. `next_page` is a string or null: a string is the opaque cursor for the next page, and null means there are no more results.

Have your parser read the issuers from `data` and treat `next_page` as nullable. When it's a string, pass it as the `page` query parameter on your next request.